"Any plugin with an explanation attached has a security problem" is the rule behind a coffee roaster's plugin alert. It fires on Claude plugins whose scans never produced a verdict, and the admin wastes time looking for a finding that doesn't exist.

The Plugins API, limited to Claude Enterprise organizations, uses `content_scan.reason` for two purposes, and the neighboring fields tell which one applies:

- With `assessment` set to `warn` or `fail`, `reason` is the main concern, or `null` if the scan reported none.
- With `status` set to `errored`, no result can be reported, and `reason` explains why there is no `assessment`. It does not name a concern.
- In all other cases, such as `pass`, `unknown`, or `processing`, `reason` is `null`.

The alert should read `status` first. Errored plugins still deserve review, under a label such as "no scan result" instead of a finding.